Before committing an afternoon to it, a city workforce office manager named Glenn wants to know what a planning workbook from Claude would contain. Claude Academy's program toolkit example gives a concrete answer. For a tech workforce program serving 120 young adults a year in Detroit, Claude produced an Excel workbook with six interconnected sheets.

The Executive Dashboard summarized key metrics, timeline and participant outcomes. The Program Design Template held the program narrative, structured for adaptation into grant proposals. The Logic Model mapped inputs through activities, outputs and short-term outcomes to long-term impact. The SWOT Analysis Matrix gave strategic recommendations in each quadrant. The Evaluation Framework laid out the measurement plan, and Resource Planning broke down staffing and the operating budget. Glenn can ask Claude for the same components in Excel, substituting his own population, program structure and targets.